# How to filter and page through List Effective Spend Limits

List Effective Spend Limits is the Claude API endpoint that reports each member's effective spend limit and period-to-date spend. It works for Claude Enterprise organizations and not for Claude Console organizations. Four optional query parameters shape the report.

**1. Pick the periods.** `period[]` accepts up to 3 of `"daily"`, `"weekly"` and `"monthly"`. Leave it out to get a row for every period in which a member resolves a limit.

**2. Pick the members.** `user_ids[]` narrows the report to particular people, identified by tagged user IDs of the form `user_...`. One request can list 100 IDs at most.

**3. Set the page size.** `limit` counts members, and it ranges from 1 to 1000 with a default of 20. All of a member's period rows stay together on one page, so the number of rows returned can exceed `limit`.

```bash
curl -G https://api.anthropic.com/v1/organizations/spend_limits/effective \
    -H 'anthropic-version: 2026-10-21' \
    -H "Authorization: Bearer $ANTHROPIC_API_KEY" \
    --data-urlencode 'period[]=monthly' \
    --data-urlencode 'user_ids[]=user_01WxYzAbCdEfGhJkMnPqRsTu'
```

**4. Follow the cursor.** Each response carries `next_page`, which is either a string or null. When it is a string, send it back in the `page` parameter to get the following page. The cursor is opaque, so copy it unchanged and do not try to build or decode one.

```bash
curl -G https://api.anthropic.com/v1/organizations/spend_limits/effective \
    -H 'anthropic-version: 2026-10-21' \
    -H "Authorization: Bearer $ANTHROPIC_API_KEY" \
    --data-urlencode 'limit=200' \
    --data-urlencode "page=$NEXT_PAGE"
```

Here `$NEXT_PAGE` holds the `next_page` value from the preceding `limit=200` response.